**Agents with context editing: which migrations need the check**

For an agent that uses context editing, the Claude Opus 5.6 migration checklist asks you to confirm that the agent saves tool results. The item covers agents coming from Claude Opus 5.5, 5, 4.8, 4.7, 4.6, 4.5 and 4.1, and from Claude Sonnet 5.5 and Claude Sonnet 5. Among the starting models in the checklist, Claude Sonnet 5.6 alone does not have this item.